The prompt came back, yet the photo-library agent never renamed the files. A developer at a stock image site had assumed that the end of his shell loop meant the work was complete.

His loop reads a Claude Managed Agents session through the Anthropic CLI and breaks at `session.status_terminated` or the first `session.status_idle`. An idle event does not always mean finished. The session can be waiting on him, marked by `stop_reason.type: requires_action`, as when a tool call is paused for approval, and the loop stops there too.

He can answer the paused call by attaching an interactive terminal:

```sh
ant beta:sessions connect "$SID"
```

The input line turns into **Allow tool call?**, offering **Yes**, **No**, or **No, and tell the agent why**. His choice is sent as `user.tool_confirmation`. Ctrl+C detaches, and the session keeps running.